A quality assurance lead notices that teams who review every change by hand tend to have thin automated tests. He wants a documented case to show his director.

Spotify's Chief Architect and VP of Engineering, Niklas Gustavsson, described one on Office Hours with Boris Cherny. Spotify divides its code base into many thousands of components. Each is owned by a particular team that is fully responsible for it: the team probably designed it originally, implemented it, and operates it.

Before Spotify invested in fleet management, its infrastructure for automating changes across repositories, the owning team was in the loop for every change merged to its code. Gustavsson said that meant that in some cases "we could be a bit sloppy on test automation," because the team could always check every pull request if it needed to.